Patent abstracts arrive by the million at a research search engine, which labels them with the Claude Message Batches API. The pipeline keeps pausing because the Scale tier's processing queue holds at most 500,000 batch requests (the individual parts of a Message Batch), and the team wants more room.

Limits above Scale belong to the Custom tier. To ask for them, contact sales through the Rate limits page in the Claude Console, at `platform.claude.com/spending/rate-limits`. This route covers an organization that needs more than the Scale tier's Message Batches limits, which also include 4,000 requests per minute.

The path differs on two platforms. An organization on Claude Models on Google Cloud (Anthropic managed) or on Claude Platform on AWS opens the same page and uses **Request higher limits**, if that option appears there.